# Decision guide: where web searches run in Claude Desktop on 3P

Administrators of Claude Desktop on third-party (3P) choose which backend executes web searches, and queries go to that backend. These questions narrow the choice.

**Do you already run an inference gateway that can execute search?** Gateway-side search leaves the search key on the server, so the key never reaches end-user devices. With LiteLLM proxy server, turn on `websearch_interception` in `callbacks` and configure a search backend in the proxy. The gateway catches the model's `web_search_20250305` request, performs the search, and hands the results back to Claude Desktop.

**Do you already have a search MCP server?** Connect it as a remote entry in `managedMcpServers`. It can be a server you host, or Amazon Bedrock AgentCore Gateway with the Web Search target enabled and JWT authentication set up through your identity provider. AgentCore is available in commercial AWS regions. Where the server is hosted decides whether search stays inside your boundary.

**Should the search backend itself stay in your network?** Use the built-in `websearch` server with `provider: "custom"`, or a self-hosted MCP server, and point it at an index that runs inside your boundary.

**Can any option hide the query from the inference provider?** None can. The model emits the search call, so the query is in the conversation under every option.

**Who else receives it?** With Amazon Bedrock, Anthropic does not receive search queries, whichever option you pick. With Microsoft Foundry, the Anthropic API, Claude Platform on AWS, Claude Models on Google Cloud (Anthropic managed), or a gateway, the query is conversation content and is covered by the data handling for that provider.